**Getting Claude token usage and spend into a CSV**

An organization on a Claude Team or Enterprise plan can download token usage and estimated spend for each user and model as a CSV. Three preset periods are offered (MTD, Last Month and Last 90 Days), along with Custom, where the start and end dates may reach back at most 90 days. Today's activity isn't included, since the newest data is yesterday's. The export starts from the "Export spend report" button in the "How much is Claude costing?" section of Analytics and finishes with "Download".